An author whose Model Context Protocol (MCP) Specification Enhancement Proposal (SEP) is closed for not fitting a Working Group's roadmap should find a documented rationale for the closure and can appeal to Core Maintainers. The closure comes from triage of the SEPs within that group's scope area. Triage, along with pushing proposals through the SEP process until they are resolved, belongs to the Working Group Lead, according to SEP-2149, a Final process proposal created 2025-01-15.